**Q: Our hardened `sshd_config` has `MaxSessions 1`. Is that OK for Claude Desktop SSH remote sessions? And do we need SFTP?**

`MaxSessions 1` is a problem if users' devices connect with Claude Desktop's built-in SSH client, because the server must then allow several sessions on one connection. You have two fixes. One is to raise the limit, for example to OpenSSH's default of 10:

```
MaxSessions 10
```

The other is to have devices use the OpenSSH client instead of the built-in one.

Turn the SFTP subsystem on. The built-in client needs SFTP. A Linux or macOS host without it can still start a session with Claude Desktop 3.1623.0 or later, the OpenSSH client, and some standard tools on the host, but features such as file attachments are off.